**Retention period for Claude Tag sessions** deletes inactive Claude Tag sessions and their transcripts on the Enterprise plan, but it leaves several other things in place. It doesn't delete Slack messages and files, memory (the notes Claude saves), artifacts (pages a session published to claude.ai), network events, or routines (scheduled and run-once tasks). The ongoing session of a routine that's on is also kept.